**I changed only the type from `coordinator` to `multiagent_20261001`, and my subagents and advisor vanished. I thought updates kept fields I didn't send?**

They do, but only after the agent is on the new type. In Claude Managed Agents (beta), the update that switches from `coordinator` overwrites the entire `multiagent` block, and each setting you omit falls back to its default. For `subagents.predefined_agents`, the default is an empty list, which is why your listed subagents disappeared. For `advisor`, the default is disabled. A migration request therefore has to repeat the agent list and the advisor setting. From then on, with the agent at `multiagent_20261001`, a setting absent from an update keeps its stored value. To recover, send another update with your agent list and advisor.